**IP ranges alone don't load every Console resource**

Permitting `160.79.104.0/23`, `153.61.224.0/22` and `2607:6bc0::/48`, Anthropic's inbound ranges, does not cover everything that Claude Console and claude.ai fetch, because both pull some resources from other hosts. Sign-in shows the gap: it loads a browser check, and a network that blocks that check can cause the sign-in to fail. The check comes from hCaptcha, so a restricted network should add `hcaptcha.com` and `*.hcaptcha.com` to its allowed hosts.